Copying an example prefix into a Claude API federation rule works only if your SPIFFE IDs are laid out the same way. Operators pick their own paths. A deployment relying on the default of spire-controller-manager's `ClusterSPIFFEID` resource gets `spiffe://<trust-domain>/ns/<namespace>/sa/<service-account>`, whereas VM and bare-metal workloads often appear as `spiffe://<trust-domain>/host/<hostname>/<service>`. Whichever layout the registration entries follow is the one to reflect in the `subject_prefix` matcher of the Anthropic Workload Identity Federation rule.